**Q: I do bookkeeping for a few businesses on Xero, NetSuite and MYOB. Without live connections, what will Claude ask me to supply for a month-end close?**

A: The `month-end-prep` skill in Anthropic's Small Business plugin sets a fallback for each ledger. For Xero, it asks for two exports: the Profit and Loss report, and the Account Transactions report with all accounts selected. It also asks for the unreconciled line count from Xero's bank reconciliation screen, because no export carries that number. For NetSuite or MYOB, it asks for the month's P&L and the month's transaction detail as two exports. MYOB has one more condition. It holds no bank balances, so the bank side of the close comes from a statement.